Choosing a Claude model for an application that needs citations to its own documents leaves options in five families. Haiku offers `claude-haiku-4-5-20251001` and `claude-haiku-5-5`. Sonnet offers `claude-sonnet-4-6`, `claude-sonnet-5`, `claude-sonnet-5-5` and `claude-sonnet-5-6`. For Opus, the choices are `claude-opus-4-5-20251101`, `claude-opus-4-6`, `claude-opus-4-7`, `claude-opus-4-8`, `claude-opus-5`, `claude-opus-5-5` and `claude-opus-5-6`. Mythos covers `claude-mythos-preview`, `claude-mythos-5`, `claude-mythos-5-1` and `claude-mythos-5-2`, while Fable covers `claude-fable-5`, `claude-fable-5-1` and `claude-fable-5-2`. Every one of them supports the search results feature and its `search_result` blocks.